Sellers who want to check on or change their stores, marketplaces and shopping feeds without leaving Claude can do so through Windsor.ai. Six services are covered: Google Merchant Center, Klaviyo, BigCommerce, WooCommerce, Amazon Seller Central and Shopify. The Claude marketplace lists the plugin that offers this reporting and updating under the name Windsor.ai for E-commerce.